**Keeping subagent spend bounded in a Claude Agent SDK query**

When an agent built with the Claude Agent SDK spawns subagents, their requests are added to the call's estimated cost, reported as `total_cost_usd` on the result message. A developer who wants to cap that contribution does so on the query itself, by setting three kinds of limits: depth, concurrency, and spend. The reported total is still an estimate computed on the client and shouldn't be treated as authoritative billing data.